Seed packets, bulbs and saplings all pass through a garden center's inventory importer, which is written in Ruby. So far the developer has described every field to Claude as a plain string and cleaned up lists, categories and mixed values by hand.

Structured outputs, the stable Claude Platform feature that makes a response follow a JSON schema, has richer building blocks in the Ruby SDK. A class that inherits from `Anthropic::BaseModel` can use four of them:

- `doc:` attaches a description to a field.
- `Anthropic::ArrayOf[T]` declares a typed array.
- `Anthropic::EnumOf[:a, :b]` limits a field to listed values.
- `Anthropic::UnionOf[T1, T2]` allows several types and maps to `anyOf`.

```ruby
class StockItem < Anthropic::BaseModel
  required :kind, Anthropic::EnumOf[:seed, :bulb, :sapling]
  required :colors, Anthropic::ArrayOf[String]
  required :height, Anthropic::UnionOf[Float, String]
  optional :care, String, doc: "watering and light advice"
end
```

Array size constraints (`min_items:`, `max_items:`) belong on `required` or `optional`, not on `ArrayOf`.